**Q: I'm drawing a network diagram for our Claude for Microsoft 365 rollout. Does traffic always pass through a proxy, or can the add-in talk to the model provider itself?**

That depends on the connection path. On the LLM gateway path, every request goes from the Claude Office add-in to your organization's gateway, and the gateway forwards it to the provider you configured. A direct connection (Bedrock direct, Vertex AI direct, or Foundry direct) has no intermediary gateway. There the add-in reads the configuration that the admin provisioned, authenticates with the identity provider, and calls Amazon Bedrock, Google Cloud Vertex AI, or Microsoft Foundry itself. Admins can separately route Foundry direct or Vertex AI direct through a gateway the organization operates, with the `azure_base_url` or `gcp_base_url` setting.